Incident response and executive communications are the two uses given for controlled sessions in one macOS scenario for the Zoom Video SDK. Such sessions come with detailed telemetry and recovery procedures integrated. The partner-built Zoom plugin for Claude, hosted in anthropics/knowledge-work-plugins on GitHub, files this scenario under the heading internal operations and runbooks.